**A colleague told me a diary study can be finished in about a week, going by the user-research skill in Anthropic's Design plugin. Is that accurate?**

Your colleague's figure is too short. The user-research skill, part of the Design plugin in Anthropic's knowledge-work-plugins repository, gives diary studies a time of 2-8 weeks, so even the low end is two weeks. The method that the skill lists at 1 week is card sorting. Diary studies are described as best for understanding behavior over time, with a sample of 10-15 participants. Their eight-week upper end is the longest of any of the skill's six methods; user interviews and A/B testing come next, each running up to four weeks.